**Q: As an admin, I set `strictPluginOnlyCustomization` to lock only `mcp`. Now a developer's skills-only plugin in `~/.claude/skills/` has vanished from Claude Code. It has no MCP servers, so why was it affected?**

The plugin's contents don't matter for this rule. When managed settings set `strictPluginOnlyCustomization` to `true`, or to an array that names at least one kind of customization to lock, Claude Code skips plugin folders in `~/.claude/skills/` and in a project's `.claude/skills/`. Those folders come from the user or the repository, not from a marketplace. Locking a single kind such as `mcp` is enough to skip the entire plugin, whatever components it includes.

The developer can install the plugin from a marketplace that your organization allows.